An investor about to sit through a management presentation, join an expert network call, speak with a customer reference or meet an advisor needs three things ready: focused questions, benchmark numbers to cite and warning signs to press on. Anthropic packages that due diligence preparation as a skill for Claude. It sits in the private-equity vertical plugin of the anthropics/financial-services repository on GitHub, under the name dd-meeting-prep.